Before Claude answers in a chat, it reads more than the newest message. The entire conversation so far and anything the user has attached are read as well. If a scientist attaches a file, discusses it and then asks a question, the file, the discussion and the question are all read ahead of the reply. The name for all of that material together is context.